Where on Microsoft Foundry can a Claude Fable or Claude Mythos model reason between tool calls? Only the Anthropic-hosted variant lists them for this. The same is true of Claude Sonnet 4.6, Claude Opus 4.6, Claude Opus 4.7, Claude Opus 5.6 and Claude Opus 4.5, the last of which needs the beta and the deprecated extended thinking. These models are all missing from the Azure-hosted list, so interleaved thinking in the Messages API reaches fewer models on Microsoft Foundry (hosted on Azure) than on Microsoft Foundry (hosted on Anthropic).